No workspace exists yet in the setup script for a zoo's animal-care log assistant, so its author is puzzled that merely registering the zoo's bucket fails with a 503 about approval.

In Enterprise Frontier Safeguards (in beta), the Admin API calls a registered customer bucket External Storage. The code `authorization_check_unavailable` in `error.details.error_code` means that Anthropic's approval for customer-owned storage couldn't be checked at that moment. It isn't limited to attaching a bucket to a workspace. Registering a bucket and activating it can return it too, as they can `grant_required`. Since neither step involves a workspace, the message there concerns the organization's approval.

The 503 response carries a `Retry-After` header. The script should read the number of seconds in that header, wait that long, and send the same request again without altering it.